Adding a resource to a beta session from the command line no longer requires stating the resource type in `ant` CLI v2 (Claude API version `2026-10-21`). The CLI sends `file` on its own, as no other value is possible for this command:

```bash
# Other arguments omitted
ant beta:sessions:resources add
```

Existing invocations that spell out `--type file` remain valid. The change amounts to `--type` becoming optional on `ant beta:sessions:resources add`.